An architecture firm reviews drawings with clients in its own web app. The developer needs one person to present a screen, the others to watch it, and some control over who may present.

The screen share functions of the Zoom Video SDK for Web are on `Stream`, from `client.getMediaStream()`. According to the Zoom plugin's navigation guide, sharing uses `startShareScreen(canvas, options?)`, `pauseShareScreen()`, `resumeShareScreen()` and `stopShareScreen()`. Viewing a share uses `startShareView(canvas, userId)` and `stopShareView()`, or `attachShareView(userId, el?)` and `detachShareView(userId, el?)`, which both return a `VideoPlayer`. State comes from `isStartShareScreenWithVideoElement()`, `getActiveShareUserId()`, `getShareStatus()` and `getShareUserList()`. The controls are `lockShare(isLocked)` and `setSharePrivilege(privilege)`.

```js
const stream = client.getMediaStream();
const userId = stream.getActiveShareUserId();
stream.attachShareView(userId);
```